`after_id` is an optional string query parameter of the Claude API's List Workspace Members endpoint, which is part of the beta organization API. It holds the ID of an object that serves as a cursor, meaning a marker for a position in the list. When a request includes it, the endpoint answers with the page of results that comes immediately after that object.

```
GET /v1/organizations/workspaces/{workspace_id}/members?after_id=<object ID>
```